A Primary Owner of a Claude Team or Enterprise organization might enable "Allow members to export their own data" and then look for a way to export only their own chats. No such control appears for that role, whose route is to export data for the entire organization. The missing control is the personal "Export data" button, which stays hidden from Primary Owners even with that setting on.